# Worked example: which models need an S3 bucket for EFS on Bedrock?

A platform team plans to adopt Enterprise Frontier Safeguards (EFS), which is in beta on Amazon Bedrock. Its application calls Claude Opus 5.6 and one other Claude model. The team wants to know whether it must connect an Amazon S3 bucket.

**The starting rule.** EFS on Bedrock becomes live when the customer's own S3 bucket is connected, and no earlier. A status of `enabled` in Bedrock doesn't override this. With no bucket connected, copies of prompts and responses sit in AWS-managed storage, a setup that is something other than EFS.

**Claude Opus 5.6.** Before any EFS setup for this model, the team checks how data retention works for Claude Opus 5.6 on Bedrock and asks AWS whether zero data retention is on. Suppose AWS confirms that it is. The team then needs no bucket for Claude Opus 5.6.

**The second model.** One engineer proposes skipping the bucket altogether, reasoning that the confirmation covers the whole application. It covers Claude Opus 5.6 alone, and nothing about other models should be inferred from it. To run the second model without a bucket, the team has to ask AWS first.

**Outcome.** The team records AWS's confirmation for Claude Opus 5.6. For the second model it has two routes: connect its own S3 bucket so that EFS is live, or put the question to AWS before sending any traffic to that model without a bucket.